`json.loads(text_block.text)` converts Claude's JSON reply into a Python object in Anthropic's batch content moderation example. It operates on the first text block of the API response, which the preceding line selects from `response.content`:

```python
text_block = next(block for block in response.content if block.type == "text")
assessment = json.loads(text_block.text)
```

The variable `response` is the result of `client.messages.create`. The parsed `assessment` is what the batch moderation function returns to its caller.